A deployment that runs the same Go binary against different workspaces can supply the workspace ID from the environment. With the Anthropic Go SDK, the variable depends on the platform. Claude Platform on AWS reads `ANTHROPIC_AWS_WORKSPACE_ID`, and Claude Models on Google Cloud (Anthropic managed) reads `ANTHROPIC_GOOGLE_CLOUD_WORKSPACE_ID`. Both clients are in beta. The alternative in code is the `WorkspaceID` field, set on the `anthropicaws.ClientConfig` passed to `anthropicaws.NewClient(ctx, cfg)` or on the `googlecloud.ClientConfig` passed to `googlecloud.NewClient(ctx, cfg)`.